# Embeddings in a Claude retrieval pipeline: one object, several jobs

An embedding is a vector that represents a piece of text. In the Claude Cookbook's March 14, 2024 tutorial on building a retrieval-augmented Claude agent with LangChain (Python, langchain-community 0.0.27, pinecone-client 3.1.0), all embeddings come from one object backed by Voyage AI's `voyage-2` model:

```python
from langchain_community.embeddings import VoyageEmbeddings
embed = VoyageEmbeddings(voyage_api_key=VOYAGE_API_KEY, model="voyage-2")
```

The object has two methods that matter here. `embed_documents(texts)` takes a list of document chunks and serves indexing. `embed_query(query)` takes one search query and serves retrieval, when the agent looks something up.

Its first job comes before any data is stored. A Pinecone index is created with a dimension, and the tutorial learns that number by experiment: `vec = embed.embed_documents(["ello"])` followed by `len(vec[0])` gave 1024. The embedding model also limits the index's metric, which has to be compatible with it. With `voyage-2` either cosine or dotproduct is acceptable, and the tutorial passes `metric="dotproduct"`.

The second job is bulk indexing. The dataset of prechunked arXiv papers is turned into a pandas dataframe with `dataset.to_pandas()` and handled 100 rows at a time. For each batch, the chunk texts are embedded together and written to the Pinecone index alongside their IDs and metadata:

```python
texts = [x["chunk"] for _, x in batch.iterrows()]
embeds = embed.embed_documents(texts)
index.upsert(vectors=zip(ids, embeds, metadata, strict=False))
```

Here `batch` is the current slice of the dataframe, `index` is the connected Pinecone index, and `ids` and `metadata` are lists built from the same rows. The third job, embedding a question with `embed_query`, happens inside the search tool that the Claude agent calls.